Replacing or stopping a Claude for Government key that was created at the tenant admin portal is a tenant administrator's task, done in that same portal. The procedure is the one used for organization keys: identify the key by the last characters in its **Key** column and confirm **Revoke**, or, when rotating, first move the tool to a new key with matching access. Look for **Settings > Admin API keys**; if the portal shows **Settings > Compliance API keys** instead, use that page.